Mei builds internal tools for a retail chain's controller. Her script asks Claude for a profit-and-loss summary, and she then formats the reply into a workbook with her own code. She wants Claude to produce the workbook itself and needs to see the whole request in one place.

Claude's Skills handle this through the API. The Claude Cookbook notebook "Claude Skills for financial applications" (October 15, 2025) makes the request in the Anthropic Python SDK with `client.beta.messages.create`, combining a `container` of skills, the code execution tool and three betas:

```python
skills = [{"type": "anthropic", "skill_id": "xlsx", "version": "latest"}]
prompt = "Create a financial dashboard Excel workbook with 2 sheets."

response = client.beta.messages.create(
    model="claude-sonnet-5-5",
    max_tokens=4096,
    container={"skills": skills},
    tools=[{"type": "code_execution_20250825", "name": "code_execution"}],
    messages=[{"role": "user", "content": prompt}],
    betas=[
        "code-execution-2025-08-25",
        "files-api-2025-04-14",
        "skills-2025-10-02",
    ],
)
```

The call sits under `client.beta`, and `client` is an `Anthropic` instance created with her API key.